**I'd like Claude to be able to check our public status page from Claude Tag. No auth involved. How do I open that up from Python?**

Create an allow entry, a domain entry with the `allow` action, on your Claude Tag Bundle. With the Python SDK, pass the Bundle's `capp_` ID, the hosts, and the action:

```python
import anthropic

client = anthropic.Anthropic()

domain = client.beta.organization.claude_tag.bundles.domains.create(
    "capp_011CZkZjLP1cWxj5EtMmdgbq",
    match={"hosts": ["status.example.com"]},
    action={"type": "allow"},
)

print(domain.id)
```

Because this call gives only hosts, the defaults apply: the entry permits `GET`, `HEAD`, and `OPTIONS` requests on port 443 and nothing more. The Claude Tag API is in beta for Claude Enterprise organizations only, and the Enterprise Admin API key in `ANTHROPIC_API_KEY` needs `write:claude_tag`.